How long does Anthropic hold on to what an organization recorded about a security control in claude.ai? Storage continues up to the point when a person clears the record or when Anthropic removes it along with the organization itself. Clearing is not always complete, though: should an error happen during clearing or replacing, the written answer might remain in storage. These rules govern the fields and the comment of a Security posture attestation.